**Required sections of `gateway.yaml`: `listen`, `oidc`, `session`, `store`, `upstreams`**

`listen`, `oidc`, `session`, `store` and `upstreams` are the five sections that every Claude apps gateway `gateway.yaml` file needs. In that order, they cover the bind address, public URL and TLS termination; the identity provider; the bearer tokens the gateway mints; PostgreSQL; and the destination for inference. Every other section is optional, and one that is left out of the file takes its default values.